**From ~200k+ tokens to ~25k in Claude Code 2.1.234**

About 25k tokens, down from ~200k+, is the context cost that Anthropic's changelog reported for loading one of Claude Code's built-in skills after release 2.1.234. The method was on-demand loading: the reference docs are brought in when they are needed. The skill that received this change is `claude-api`.